A maximum of 3-5 focused questions is the limit on clarification when a new protocol is started with Anthropic's clinical-trial-protocol skill. Specific endpoints and sample sizes are off the list because later steps collect them, and anything that can reasonably be inferred is not to be asked either. The questions that remain deal with what the device or drug is and how it works, rather than detailed study design. These rules for Claude come from the Clinical Trial Initialization Skill in the anthropics/healthcare repository.